**Keeping a whole team from switching models on release day**

An administrator rolling out Claude Code to a team on Claude Platform on AWS (Anthropic's API with AWS authentication and billing) has to consider that a new model release can shift every user simultaneously. The remedy is to pin versions: state the exact model ID for each model family rather than leaving the choice to defaults. Four environment variables carry the pins, one each for Fable, Opus, Sonnet and Haiku, for example:

```bash
export ANTHROPIC_DEFAULT_FABLE_MODEL=claude-fable-5
export ANTHROPIC_DEFAULT_OPUS_MODEL=claude-opus-4-8
export ANTHROPIC_DEFAULT_SONNET_MODEL=claude-sonnet-5
export ANTHROPIC_DEFAULT_HAIKU_MODEL=claude-haiku-4-5
```